# Questions and answers: files, MCP and diagnostics in Claude Code, summer 2025

**When could Claude Code first read a PDF?**
Support for reading PDFs was added in version 1.0.58 on July 23, 2025.

**How much of a file did an @-mention include?**
An @-mention refers to a file from the prompt. Version 1.0.53 (July 18, 2025) moved the truncation point for such files from 100 lines to 2000 lines.

**Did hidden files appear in suggestions?**
They did from version 1.0.64 (July 30, 2025), which added hidden files to both file search and @-mention suggestions.

**At what point did the auto-compact warning appear?**
Version 1.0.51 (July 11, 2025) increased its threshold to 80%. The earlier threshold was 60%.

**Which key undid prompt input?**
Version 1.0.45 (July 10, 2025) assigned undo to Ctrl+_. The change matched zsh's undo shortcut and avoided breaking existing Ctrl+U behavior.

**What changed for MCP (Model Context Protocol) servers?**
Three releases contributed. Server configuration gained variable expansion in 1.0.48 (July 10, 2025), support for MCP server instructions came in 1.0.52 (July 18, 2025), and 1.0.58 improved the server health status display in this command:

```
claude mcp list
```

**What could `/doctor` diagnose?**
Starting with 1.0.51, `/doctor` helped identify and fix invalid settings files. Version 1.0.68 (August 4, 2025) extended the command with CLAUDE.md and MCP tool context so that users could debug on their own.